**Q: Am I right that with the advisor strategy, a smaller Claude model does most of the work and only calls in the big model occasionally?**

That's how it works. In the advisor strategy on the Claude Platform, a smaller model like Sonnet calls a frontier model at key moments, such as evaluating work before it ships. Anthropic's August 2026 cost guide describes the advisor tool as letting a smaller model consult a frontier model only when it hits a wall. Most of the task runs on the smaller model, and you pay for the larger model only where its judgment is applied. The guide lists this strategy as a cost lever together with prompt caching, batch processing and the effort parameter.